To learn why Anthropic personnel may look at an organization's content, read the organization's agreement with Anthropic and the Usage Policies, which govern the permitted purposes. Receiving an audit record through the Compliance API neither widens nor narrows those purposes. An organization that has the record and one that lacks it are each still bound by those governing terms, because Access Transparency, the feature that produces the record, only documents access.